Before adopting a Model Context Protocol (MCP) server found in a listing on registry.modelcontextprotocol.io, a user should evaluate the server and check that it suits the intended use case. A listing there carries no promise of safety, accuracy, completeness, durability or availability, and the operators accept no responsibility for listed servers or for the data about them and their developers. This comes from the "No Warranties" clause of the Official MCP Registry Terms of Service, under which the preview-stage Registry is offered "as is" and such evaluation is highly recommended.